`quality_convention` and `oee_basis` are required strings on the claude-for-manufacturing pulse day record that explain its OEE (overall equipment effectiveness) numbers. `quality_convention` says whether quality is "good ÷ (good + scrap)" or first-pass yield, as the report stated it. `oee_basis` says how the site figure was rolled up, and which assets were excluded and why.

```yaml
quality_convention: "good ÷ (good + scrap); no rework column"
oee_basis: "time-weighted across 5 assets; DOOSAN-PUMA-03 excluded, no output recorded"
```